Regenerate Organization Webhook Endpoint Signing Secret is a beta endpoint of the Claude API. It swaps out the signing secret of one organization webhook endpoint, and the previous secret becomes invalid at once. The method is POST, and the path carries the ID of the webhook endpoint:

```
POST /v1/organizations/webhooks/{webhook_endpoint_id}/regenerate_signing_secret
```

Requests need the header `anthropic-beta: webhooks-2026-10-07`. Anthropic must have turned organization webhook endpoints on for the organization, and organizations with HIPAA readiness enabled cannot use them.